Parody and fan profiles on Claude come with a labeling requirement. A Claude profile of this kind must say that it's a parody or fan profile in both its name and its bio. Its username can't be just the name of the person or brand. If you can't get a fan or parody username you think you should have, contact support, though no username is promised. Claude profiles and usernames are in beta on Ultra plans.